**Why a member's course may be absent from your Claude Academy enrollment list**

A member signed in to a personal account when enrolling in a Claude Academy course gets that enrollment counted there, so your organization's Admin API list omits it. For a course brought from the former site, Skilljar, what matters is the sign-in at the member's first transfer of courses; if one of those counts toward your organization, courses arriving afterward can as well. Between enrolling on Claude Academy and bringing the course from Skilljar, whichever happened first governs what `GET /v1/organizations/academy/enrollments` lists.